A command-line tool drafts release notes by asking an agent on Claude Managed Agents to summarize a repository. Its author, working in Java, prints each whole event and gets a cluttered terminal, when all the user wants is the agent's words.

Those words arrive in agent message events on the session's event stream. In the Anthropic Java SDK, where sessions are reached through `client.beta()`, check `event.isAgentMessage()` and then get the typed message with `asAgentMessage()`. Its `content()` holds blocks. Calling `block.text()` yields a text block only when one is present, so the code uses `ifPresent`, and `textBlock.text()` gives the string itself.

```java
try (var stream = client.beta().sessions().events().streamStreaming(session.id())) {
    // send the user message here, after the stream is open
    for (var event : stream) { // Java SDK 3.3.0+
        if (event.isAgentMessage()) {
            event.asAgentMessage().content().forEach(block -> block.text().ifPresent(textBlock -> System.out.print(textBlock.text())));
        }
    }
}
```

Blocks without text print nothing.